Every morning Henrik, a bioinformatician, retypes an export command so that his Mac can find Claude Code. A permanent fix, applied once, saves the install folder `~/.local/bin` to PATH in his shell configuration file. For Zsh, the macOS default:

```bash
printf '\nexport PATH="$HOME/.local/bin:$PATH"\n' >> ~/.zshrc
source ~/.zshrc
```

The first command prints nothing when it works. The second applies the line to the current window; closing and reopening the terminal is an alternative. Running `claude --version` verifies the result.

On his Linux server, which uses Bash, Henrik runs the same two commands with `~/.bashrc` in place of `~/.zshrc`. That file is for Bash on Linux; Bash on macOS takes the line in `~/.bash_profile` instead. With another shell such as fish or Nushell, he would add `~/.local/bin` using that shell's own configuration syntax and restart the terminal.